**The exception to "conversation content is not retained"**

Prompts sent to the Claude API and the outputs Claude returns are, by Anthropic's default, not kept. A developer relying on that default should know where it stops. For one category of models, retention lasting 30 days is required, and the requirement lifts only for organizations that qualify to use those models with zero data retention. Anthropic's name for this category is Covered Models.